**Our company is split across AWS, Google Cloud and Microsoft Foundry, and three teams want Claude to request shell commands. Will one of them be left out?**

All three are covered. Claude's bash tool, which lets Claude ask your application to run shell commands, is available through the Messages API on these platforms:

- Claude API
- Amazon Bedrock
- Amazon Bedrock (bedrock-runtime)
- Claude Platform on AWS
- Claude Models on Google Cloud (Anthropic managed)
- Claude Models on Google Cloud (Google managed)
- Microsoft Foundry

The tool has stable status on each of them and is offered for every model. Whichever platform a team picks, the commands run in a bash session owned by that team's application, because the bash tool is a client tool.